**A deprecated command still shown in Zoom's Virtual Agent samples**

Developers reading zoom/virtual-assistant-android-sample or zoom/virtual-assistant-iOS-sample will find a command documented there that the same samples label deprecated. The partner-built Zoom plugin for Claude warns about this contradiction in the samples validation of its virtual-agent skill. The command in question is a JSON object with a `cmd` field and a `value` field, known as the legacy `openURL` contract:

```json
{"cmd":"openURL","value":"..."}
```